**Can I switch on a verification program in the Claude Console myself, before Anthropic has sent us anything?**

No. Your organization must already have a grant, meaning that Anthropic has issued the program to it. Grants appear in the Claude Console only after Anthropic issues one, so until then there is nothing for you to enable. To get one, go to Anthropic's Verification Portal, see which programs are available, and apply for the one you want. After approval, Anthropic issues the program, and an organization Admin can then set up workspace access in the Console.